**Who can create and bind a boundary for Claude Tag's identity?**

Limiting Claude Tag's Google Cloud identity to your own organization, folders, or projects takes two actions, creating a Principal Access Boundary policy and binding it, and each has its own role requirement at the organization level. Whoever creates the policy needs `roles/iam.principalAccessBoundaryAdmin` on the organization. Whoever binds it to the principal set holding the identity Claude acts as needs a role for that principal set, together with `roles/iam.principalAccessBoundaryUser` on the organization.